The Admin API reference for Claude Platform, at `https://platform.claude.com/docs/en/api/admin.md`, holds the endpoint-level detail of the platform's organization management API. It gives the parameters that endpoints accept, the responses they return and the way pagination works. Authentication and SDK or CLI usage are the subject of a different page, the Admin API guide at `https://platform.claude.com/docs/en/manage-claude/admin-api.md`.